To tell servers that its language model can use tools during server-requested generations, a Model Context Protocol (MCP) client sends this declaration:

```json
{"_meta": {"io.modelcontextprotocol/clientCapabilities": {"sampling": {"tools": {}}}}}
```

A client that supports context inclusion, a deprecated option, sends a different key:

```json
{"_meta": {"io.modelcontextprotocol/clientCapabilities": {"sampling": {"context": {}}}}}
```

These two are known as `sampling.tools` and `sampling.context`. Both are variants of the `sampling` capability and sit within the client capabilities object in `_meta`. Protocol version `2026-07-28` deprecates the whole Sampling feature.